**I'm new to Claude Desktop. A card showed up suggesting a skill. Do I have to go find it somewhere else to add it?**

You can add it from the card itself. Claude Desktop v1.26832.0 (2026-08-06) added the ability to act directly on suggestion cards for two kinds of item: suggested skills in local sessions, and plugins from your personal marketplaces. Keep the scope of each in mind. For skills, the release covered suggestions in local sessions, and for plugins, it covered those that come from your own personal marketplaces. If your card fits one of those cases and your app is on v1.26832.0 or later, add the item right there.